**Update a Telemetry Destination: three ways to reach it**

Update a Telemetry Destination is the Claude API endpoint `POST /v1/organizations/telemetry_destinations/{destination_id}`. It changes the settings, state or workspace coverage of an OpenTelemetry destination, which is an OTLP/HTTP endpoint that receives exported spans. Besides the direct host `api.anthropic.com`, the endpoint can be called through Claude Platform on AWS and through Google Cloud (Anthropic managed). Each route has its own base URL and its own authentication. AWS calls go to `aws-external-anthropic.$AWS_REGION.api.aws` with SigV4 signing, while Google Cloud calls go to `claude.googleapis.com` with a bearer token from `gcloud`.